Anyone wanting to test a contact-data service at no cost is pointed to rocketreach.co by a listing in the Claude marketplace, which says the service can be tried for free there. The listing is for RocketReach, the connector that it describes as searching 700M+ professional profiles and 60M companies for verified work emails, phone numbers and company data.